A developer working out which OAuth scope a Zoom Phone call needs can read the name in four parts: the product `phone`, an action such as `read` or `delete`, a resource such as `external_contact`, and a level. Across the directory, emergency address, emergency service location, external contact, fax and firmware update rule endpoints, each endpoint is offered at the `admin` level and at the `master` level. These `phone:<action>:<resource>:<level>` names are tabulated in `skills/oauth/references/granular-scopes.md`, part of the Zoom plugin for Claude in anthropics/knowledge-work-plugins (`partner-built/zoom-plugin`).